Priya runs IT for a freight company, and a few dispatchers report that Claude can't read their Outlook mail from older laptops. They see error AADSTS53000. A colleague suggests loosening the device rule so that either a compliant device or multi-factor authentication (MFA) is enough.

That change is the wrong fix for the Microsoft 365 connector for Claude, which is subject to Microsoft Entra Conditional Access on work or school accounts. In Anthropic's testing, the MFA proof carries through the stored connection just as the device record does. An "either one" policy can end up satisfied for every member, and the device requirement stops doing anything reliable.

Priya leaves the policy unchanged and keeps it assigned to the Claude applications, since excluding them removes the check. Blocked dispatchers reconnect from a device that meets the policy, in a browser signed in to the organization.